**Q: My shoots use several cameras plus sound recorded on its own. I was told Eddie AI copes with both. Is that right?**

Yes, going by Eddie AI's own listing in the Claude marketplace, which says: "Multicam? Synced. Separate audio? Handled. A-roll and B-roll? Logged." That covers three claims. Multicam footage, meaning the same scene filmed by more than one camera, gets synced. Audio recorded separately from the video is handled. A-roll (the main footage, such as the interview itself) and B-roll (the supporting cutaway shots) are both logged. The plugin's listed tools include `create_multicam_group` and `assign_media_to_multicam_group` for multicam material.